`tunnel-setup` is the Kubernetes Secret that holds the setup token for a Claude Enterprise MCP tunnel, under the key `setup-token`. The setup token lets the stack's setup component add its certificate authority to the tunnel. In bash or zsh, delete any old copy, then paste the token at the silent prompt. On success, `kubectl` prints `secret/tunnel-setup created`.

```bash
kubectl -n mcp-tunnel delete secret tunnel-setup --ignore-not-found
(
  printf 'Setup token: '; read -rs TOKEN; echo
  [ -n "$TOKEN" ] && printf %s "$TOKEN" |
    kubectl -n mcp-tunnel create secret generic tunnel-setup \
      --from-file=setup-token=/dev/stdin
)
```